**Recording when an MCP OAuth token expires**

An OAuth access token stored in a vault can carry its expiry time. Write the moment as an RFC 3339 date-time such as `2035-01-01T00:00:00Z`, and make sure it has not yet passed, because only a future time is valid. You can also leave the expiry out altogether. In the Claude API's beta call `POST /v1/vaults/{vault_id}/credentials`, this value sits next to `access_token` in an `auth` object of type `"mcp_oauth"` (OAuth for a Model Context Protocol server), under the name `expires_at`.